A coding agent is running a test suite when the user types, "also update the changelog." The developer's first version cancels the run and starts over with the new request.

In an agentic loop on the Claude Messages API, a mid-conversation system message can relay those words without restarting the turn. It goes right after the `user` message delivering the `tool_result` blocks, before Claude's next turn. The end of `messages` looks like this:

```json
[
  { "role": "user", "content": [
    { "type": "tool_result", "tool_use_id": "toolu_01", "content": "12 passed, 0 failed" }
  ] },
  { "role": "system", "content": "The user sent the following message while you were working: also update the changelog before you finish." }
]
```

Claude Sonnet 5.5 and Claude Haiku 5.5 are exceptions and might ignore it. On those two models, the user's words go in a `text` block after the last `tool_result` in the same `user` message.